`items.state.disabled.reason` is a read-only attribute of the `anthropic_beta_telemetry_destinations` data source in the Anthropic Terraform provider. Each entry in `items` is a telemetry destination, and its `state` tells whether it receives deliveries. For a disabled destination, `reason` records whether a caller or the API disabled it and, when the API did, why. The attribute has four nested attributes, all read-only: `caller`, `invalid_address`, `redirect` and `sustained_failure`.